**`claude rm <id>`**

`claude rm <id>` deletes a Claude Code background session, identified by its ID. The command leaves the session's transcript, the JSONL file holding the conversation, in place on disk. You can therefore still reach that conversation afterward through `claude --resume`. Transcript deletion happens by other routes: the retention sweep, or `claude purge` for a project's transcripts.

```bash
claude rm <id>
claude --resume
```